Two colleagues at an insurance firm hit outages on the same afternoon and compare screens. Their Claude Code errors look alike, but each ends by pointing to a different place, and they disagree about which one is right.

Both are. In Claude Code, the trailing sentence of `API Error: 500 Internal server error` and `API Error: Repeated 529 Overloaded errors` names where to check service health, and it varies by provider. On the Anthropic API, it points to status.claude.com. Configurations for Amazon Bedrock, Google Cloud's Agent Platform, and Microsoft Foundry name that provider's service status. With a custom `ANTHROPIC_BASE_URL`, the sentence names the gateway host.

The colleague on Amazon Bedrock should check the status page that her message names, while the one connecting through a custom base URL should look at the gateway host shown in his.